The keep-tail version of the on-demand compaction loop (Claude API, beta header `compact-2026-09-04`) differs from the standard loop in two places. First, the compaction request holds only the older messages instead of the whole history. Second, the returned summary block is followed by the turns that were kept instead of standing alone as the new history. Nothing else moves: the rules for continuing from the summary, the `stop_reason` check on the compaction response, and all requests made after the history is swapped work as they do in the standard loop.